**Threat model: where a hostile page can send a TypeScript browser agent**

*System.* Claude drives a containerized browser through the beta browser toolset in Anthropic's TypeScript SDK. The driver uses Playwright. A `urlPolicy` function checks the URL of each `navigate` call using `isAllowed(url)`, the developer's own function that returns `true` for permitted URLs.

*Threat 1: a permitted page reaches a forbidden host.* Embedded scripts and images, redirects, clicked links, and submitted forms never pass through `urlPolicy`. Mitigate with egress rules on the container, and add a request hook that shares the policy's rules:

```typescript
await context.route("**/*", (route) =>
  isAllowed(route.request().url()) ? route.continue() : route.abort("blockedbyclient")
);
```

Residual risk: this hook is not called for service-worker requests, redirect hops, or WebSocket handshakes.

*Threat 2: traffic neither check can judge.* The URL policy cannot tell what address a name resolves to, and interception sees only part of the browser's requests. The mitigation is an egress policy in the container's network with three rules:

| Rule | Detail |
|---|---|
| Deny internal ranges | Link-local and private addresses, IPv4 and IPv6, including the cloud metadata address `169.254.169.254` |
| Allow only needed hosts | If the rules match IP addresses, resolve the permitted hostnames at container start |
| Restrict DNS | Only the container's resolver |

*Threat 3: services on loopback.* A Kubernetes NetworkPolicy or cloud firewall is enforced outside the container and has no view of loopback traffic inside it. If those are the only rules, a page can connect to anything listening locally. A DevTools port is the notable example: it lists the browser's open tabs along with the address that controls each tab.